A freelance C++ developer is wiring Zoom meetings into an architectural walkthrough made in Unreal. A call she makes from a Blueprint graph acts differently from what she expected after reading Zoom's native reference, and she is unsure which part of the stack to blame.

The Unreal architecture page for the Zoom Meeting SDK, part of the partner-built Zoom plugin for Claude, states one key concept that fits her case: always separate wrapper behavior from core SDK behavior. Wrapper behavior is Unreal-specific. It belongs to the Unreal wrapper layer, which adapts methods for Blueprint and C++. Core SDK behavior follows native reference semantics and belongs to the core Meeting SDK layer, the native behavior baseline.

She applies the rule by splitting her question in two. One question asks what the core SDK does according to the native reference. The other asks what the Unreal wrapper does when it adapts that method for her Blueprint graph.